**A hidden plugin still present on some devices**

When a device running Claude Desktop on 3P keeps a plugin set to `"not_available"`, or receives nothing from a newly configured marketplace, the app version is worth checking. Releases before 20.3155.0 skip an entry with per-plugin levels altogether: no plugins are added from it, and those already on the device remain. For this reason, all devices need the update before the entry's `installationPreference` becomes `"by_plugin"`.